**Rules for `response_format` type and schema on the compatibility layer**

`response_format`, the OpenAI request field that sets the output format, is narrower on the Claude API's OpenAI SDK compatibility layer than on OpenAI. It accepts only `json_schema` with `strict: true`, and setting `json_object` or `text` returns a 400 error. The schema has a rule of its own, which holds except on Claude 5.5 and earlier models: a keyword that isn't part of JSON Schema, such as a custom `x-order`, also returns a 400 error. `nullable` is the exception, accepted on strings, numbers, booleans, arrays, and enums.